`bid-no-bid.md`, a reference file of the `customer-inquiry-intake` skill in Anthropic's Claude for Manufacturing plugin, treats a defensible no-bid (a recommendation not to quote) as a win. Its argument is that quoting is expensive, often taking hours of the department's most senior person. In its words, "Quoting a job you will lose, or one you should not want, is pure cost." A wrong material, a tolerance the plant has never held, a size outside the envelope or an impossible date each marks a job that is either not won or is won and then loses money.